A runner tells a marathon-training app's developer that she asked to be disconnected from it, and wants confirmation. The backend recorded a successful request and never looked at the reply.

With signing in with Claude (beta), the proof is in the body returned by the revocation endpoint, `https://auth.claude.com/v1/oauth/revoke`. It names the sign-in connection (the lasting link between app and Claude account) that ended:

```json
{
  "revoked_connection_ids": ["ocon_01HV9Z"]
}
```

If `revoked_connection_ids` is an empty list, the request unlinked nothing. The connection might have ended already, or the token sent might not meet the sign-in revocation rules. The app should check the list before confirming anything to the runner. When the list is empty and the link might still be active, the developer unlinks in the Claude Console or has the runner unlink on claude.ai.